Ingrid is the primary release manager for an upcoming Model Context Protocol (MCP) specification. A release-blocking defect surfaced five days before publication, formal reviews closed weeks ago, and a week-long vote would end after the release date. She is tempted to gather a few quick approvals in private messages.

MCP's critical fix procedure, used after hard freeze (1 month before release), gives her a proper route. She opens a recorded vote of all eligible Core Maintainers, and that vote can take place outside the review window. More than half of the Core Maintainers must approve the fix.

As primary release manager, Ingrid can also shorten the seven-day voting period. The condition is notice: she must tell every eligible Core Maintainer both the deadline and the reason for it.